**One request, two retention clocks**

*Trying to draw a lifecycle for a Claude code execution call: I upload a spreadsheet, Claude builds a chart. Does everything disappear together?*

No, plan for two separate lifetimes. The code execution tool runs in a server-side sandbox container, and all data processed inside it is retained for up to 30 days. That includes uploaded files, execution artifacts and outputs.

Files that code execution creates in the Files API, Anthropic's interface for uploading and downloading files, follow another rule: they persist until you delete them. A chart saved there has no 30-day limit, and you can retrieve it with `GET /v1/files/{file_id}/content` for as long as you keep it. Removing it is up to you.